Greg, a Windows administrator at an insurance broker, created a first Group Policy for Claude Desktop with a single new setting. The PCs get their connection from a bootstrap server, the server that delivers configuration to the app. PCs running an older release lost their connection after the policy landed, while updated PCs were fine.

On Windows, a machine policy (`HKLM`) that holds only keys the installed Claude Desktop version doesn't recognize turns off the settings from the in-app configuration window, the Enterprise Admin Console, or a bootstrap server. That includes the connection. If the policy also holds a key that the version recognizes, Claude Desktop ignores the unrecognized key instead.

Greg's policy held nothing that the older release knew. He should update Claude Desktop on each PC before adding a key that its version doesn't recognize.